# Worked example: a web project across two Claude Desktop releases

A developer keeps two Claude Code session windows open in Claude Desktop and previews a web app in the Browser preview, where a session can start the project's dev server. A scheduled task also runs against the project overnight.

**On v1.26832.0 (2026-08-06).**

1. She quit the app with both windows open. At the next launch both came back, because this release added session-window restore for Claude Code session windows that were open at quit.
2. Claude asked to start the dev server. The "Always allow" option was gone, so she approved that one start.
3. The server crashed. It did not restart silently; the app asked her again, as it did for each new start.
4. A suggestion card offered a skill in her local session, and she added it from the card. The release allowed the same for plugins from her personal marketplaces.

**On v1.28929.0 (2026-08-11).**

1. She approved the dev server command once. Later starts of the same command needed no further approval, since sessions now approved each distinct command one time.
2. She switched to a different dev server command and received a new prompt, because it was a distinct command.
3. The overnight scheduled task could no longer start a dev server in the Browser preview. This release removed that ability from scheduled-task runs and other unattended sessions.

| Situation | v1.26832.0 | v1.28929.0 |
|---|---|---|
| Approval frequency | Every new start | Once per distinct command |
| Unattended session starts a server | Ability not yet removed | Removed |